**Q: Bedrock user. The model menu in Claude Code for VS Code shows a short ID instead of my application inference profile ARN. Where did the full ARN go?**

It's in the tooltip. Claude Code 2.1.334, released December 1, 2026, improved the model menu in the new look of Claude Code in VS Code on Bedrock. Application inference profile ARNs began showing as either a model family or a short ID, and the full ARN was kept in the entry's tooltip. A short label in the menu is therefore expected: check the tooltip when you need to confirm exactly which application inference profile an entry stands for. The change was reported for the new look and for Bedrock.